Retrieving or deleting a single version of a skill requires naming both the skill and the version in the URL. The HTTP method then picks the action, with GET fetching the version and DELETE removing it:

```
GET    /v1/skills/{skill_id}/versions/{version}   (retrieve)
DELETE /v1/skills/{skill_id}/versions/{version}   (delete)
```

Within the Claude API's beta Skills API, these routes are the Get Skill Version and Delete Skill Version endpoints.